At an insurance agency, the identity administrator set things up so that membership in certain Okta groups decides each person's role in Claude. People can sign in, yet nobody receives the role she mapped. The feature involved is group mappings: JIT or SCIM provisioning with **Enable group mappings** turned on. JIT provisions people at first login, while SCIM has Okta provision them automatically and is limited to Enterprise plans and eligible Console organizations.

Group mappings need the Okta SAML app for Claude to send group information. She adds a Group Attribute Statement named "groups" with a filter that includes every Okta group mapped to a Claude role or seat type. Without that statement, sign-ins carry no group information and users can't be assigned a mapped role. Under JIT, a user whose sign-in includes no mapped group is also removed from the organization at their next login.